**Q: When a request to my 2026-07-28 MCP server fails, should I be looking at the Inspector's Network tab or its Protocol tab?**

It depends on which layer you are debugging. The modern era of MCP standardizes a set of `Mcp-*` HTTP headers and introduces a richer JSON-RPC error taxonomy (SEP-2243 and SEP-2575), and the MCP Inspector splits those between two monitoring tabs.

The Network tab is the HTTP view. It highlights mirrored `Mcp-*` headers and decodes sentinel values. The Protocol tab is the JSON-RPC view, where each spec error renders distinctly instead of as a generic failure.

One failure shows up in both. An unsupported version appears in Network as `400 Bad Request` and in Protocol as `-32022` UnsupportedProtocolVersion, along with the versions the server does support.